**Noticed something odd: the second Claude Managed Agents session I started on our repo came up quicker than the first. Fluke, or expected?**

Expected. Claude Managed Agents (beta, header `managed-agents-2026-04-01`) caches the GitHub repositories that get mounted into session sandboxes. A repository is mounted by adding a `github_repository` resource when the session is created, and once a repository has been used, future sessions that use that same repository start faster.

So if your workflow opens a new session each time someone asks for a code review on one project, the later sessions gain from the cache. The speedup is tied to reusing the same repository.